**Design note: tools as a searchable catalog**

*Goal.* Let a Claude application reach a large and growing set of tools. The design follows the Claude Cookbook recipe "Tool search with embeddings", published November 24, 2025, which uses semantic embeddings for dynamic tool discovery at a scale of thousands of tools. The recipe is written in Python.

*What Claude receives.* Claude starts with a single tool called `tool_search` and not with hundreds of definitions. That tool returns relevant capabilities when they are asked for, so tools act as resources to be discovered.

*Where the search runs.* The implementation is client-side, in the application's own code. Embeddings, which are vectors that capture the meaning of text, let the application find tools that match the context of the task.

*Where the tools live.* The catalog is an ordinary Python list named `TOOL_LIBRARY`. Every entry is a dictionary holding `name`, `description` and `input_schema`, and the schema is an object type with `properties` and a `required` list:

```python
{
    "name": "get_air_quality",
    "description": "Get current air quality index and pollutant levels for a location",
    "input_schema": {
        "type": "object",
        "properties": {
            "location": {
                "type": "string",
                "description": "City name or coordinates",
            }
        },
        "required": ["location"],
    },
}
```

The recipe's other three weather entries are `get_weather`, `get_forecast` and `get_timezone`.

*What else can go in the catalog.* Weather is only an example domain. The same pattern serves libraries built around internal APIs, database operations, internal systems or third-party integrations. It is already in production use among teams with large tool ecosystems for whom context efficiency is critical.